`#governance-wg` is the Discord channel of the Model Context Protocol (MCP) Governance Working Group and one of two places for open Q&A, the other being project-wide Core Maintainer office hours. The group holds no office hours of its own. GitHub Discussions in the specification repository are kept for meeting notes, and the group's category there, `Meeting Notes - Governance WG`, is to be created during charter setup.